The AI Governance Currency Watch (`references/currency-watch.md` in Anthropic's `ai-governance-legal` plugin, repository anthropics/claude-for-legal) opens with a staleness check. A skill that reads the file is told to look at the last-verified date before anything else. If that date is more than 90 days old, the file counts as stale and each entry must be verified before use. In that case the skill is to say: "The currency watch was last verified [date] — [N] months ago. I'm using it as a checklist of areas to search, not as a source of current status."